**Planning context space and cache hits when Claude reasons**

Developers who budget the context window of a Claude API conversation need to allow room for Claude's reasoning as well as for prompts and answers. Those who rely on prompt caching have a second concern, since certain changes invalidate what was cached. Reasoning can be cached: set the `cache_control` breakpoint on a block that comes after it, because the API rejects a breakpoint on the reasoning block itself. The feature behind both the context use and the cache behavior is Claude's thinking, which appears in responses as thinking blocks.